**Can Claude Sonnet 4.6 take both the old token-budget style of thinking and the newer automatic one, or must I pick a model per style?**

One model covers both. Claude Sonnet 4.6 (`claude-sonnet-4-6`) and Claude Opus 4.6 (`claude-opus-4-6`) each accept two forms of the Claude API `thinking` parameter:

- Adaptive thinking, `thinking: {"type": "adaptive"}`, in which Claude determines when and how much to think.
- Manual extended thinking, `thinking: {"type": "enabled", "budget_tokens": N}`, the legacy mechanism in which you set a token target.

Neither form is active until you ask for it. Thinking is off by default on both models, so a request that omits `thinking` gets none. If you expect to move to Claude 4.7 or later, note that those models reject the manual form with a 400 error.